Values such as `PDF-Processing`, `pdf_processing` and `claude-pdf-helper` all break the naming rules for a custom Agent Skill, a reusable package of instructions for Claude. The first has capitals and the second an underscore, while only hyphens, digits and lowercase letters are permitted. The third contains `claude`, which is reserved along with `anthropic`. A value longer than 64 characters or one with XML tags is also invalid. These rules govern the `name` field in the frontmatter of `SKILL.md`:

```yaml
---
name: your-skill-name
description: Brief description of what this Skill does and when to use it
---
```